**If we use Claude Tag in a private Slack channel, does what it learns spread to the rest of the workspace? And does it start from nothing in there?**

No on both counts. In a private channel, Claude Tag reads the shared workspace memory, the pool that public channels can add to, so notes saved there are available to it. It writes only to that private channel's own store, and nothing it learns in the channel leaks into the shared pool. The flow runs one way, from the workspace into the private channel.

Direct messages and other Slack workspaces always keep their memory separate, whether the channel you're working in is public or private.